The quick start path of the privacy-legal cold-start-interview skill (anthropics/claude-for-legal repository) tells Claude to ask only two things: Part 0 of the interview, which covers role, practice setting and integrations, and the regulatory footprint. Everything else in the config is written with `[DEFAULT]` markers, including data processing agreement (DPA) positions, data subject access request (DSAR) timing and privacy impact assessment (PIA) thresholds. Two commands let the user go further later, the first running the whole interview and the second redoing one part:

```
/privacy-legal:cold-start-interview --full
/privacy-legal:cold-start-interview --redo <section>
```